# Forum thread: "Where does peek() go on an AsyncStreamResponse?"

**Asked:** I use the Anthropic Java SDK to stream meeting summaries from Claude. I want to print text live and save the whole reply. The synchronous examples use `peek()`, but my client is asynchronous. What is the equivalent?

**Accepted answer:** You want the same helper, `MessageAccumulator` from `com.anthropic.helpers`. It records stream events as your code processes them and produces a `Message` similar to a non-streaming response. On an async stream, the accumulator is called inside the `subscribe()` lambda, with no `peek()` step:

```java
MessageAccumulator messageAccumulator = MessageAccumulator.create();

client.async().messages()
    .createStreaming(createParams)
    .subscribe(event -> messageAccumulator.accumulate(event).contentBlockDelta().stream()
        .flatMap(deltaEvent -> deltaEvent.delta().text().stream())
        .forEach(textDelta -> IO.print(textDelta.text())))
    .onCompleteFuture()
    .join();

Message message = messageAccumulator.message();
```

Notice that `.contentBlockDelta()` chains straight onto `accumulate(event)`. That is the first of three hops from a `RawMessageStreamEvent` to printable text. It gives the content block delta event, `deltaEvent.delta().text()` gives the text delta, and `textDelta.text()` gives the text itself.

**Follow-up:** Is the `join()` needed?

**Reply:** Wait for the stream to finish before you read `message()`. Async streaming does not block the calling thread, so `onCompleteFuture()` supplies a future for the stream's end, and `.join()` waits on it. That future also accepts `.whenComplete((unused, error) -> ...)` when you want a callback: `error` is null if the stream succeeded and holds the failure if it did not.

**Comment:** `IO.print` belongs to the JDK 25 style. The API calls are identical on every supported JDK from Java 8 up, so older projects print through `System.out`.